**Spot the mistakes: a draft semantic search with Voyage AI in Python**

The draft below should find the document closest in meaning to a question, using embeddings (vectors that represent text) from Voyage AI by MongoDB. It departs from the working pattern in three places. Assume that `documents` is a list of strings and `query` is one string.

```python
import numpy as np
import voyageai

vo = voyageai.Client()
doc_embds = vo.embed(documents, model="voyage-4", input_type="document")
query_embd = vo.embed([query], model="voyage-4", input_type="document").embeddings[0]
similarities = np.dot(doc_embds, query_embd)
print(np.argmax(similarities))
```

**Mistake 1: the result object is used as if it were the vectors.** `embed()` returns an object, and the vectors sit in its `embeddings` attribute, a list with one entry per input text. With `voyage-4` called this way, each entry holds 1024 floating-point numbers.

**Mistake 2: the question is labeled as a document.** In retrieval, the texts being searched take `input_type="document"`, and the search question takes `input_type="query"`.

**Mistake 3: an index is printed instead of a text.** `np.argmax(similarities)` gives the position of the best match, which still has to be looked up in `documents`.

Corrected lines:

```python
doc_embds = vo.embed(documents, model="voyage-4", input_type="document").embeddings
query_embd = vo.embed([query], model="voyage-4", input_type="query").embeddings[0]
similarities = np.dot(doc_embds, query_embd)
retrieved_id = np.argmax(similarities)
print(documents[retrieved_id])
```

**What looks suspicious but is correct.** `np.dot` needs no replacement, since Voyage AI embeddings are normalized to length 1 and their dot product therefore equals cosine similarity. Wrapping the query as `[query]` and taking `.embeddings[0]` is also right. Both calls name `voyage-4`, as the quickstart in Claude Platform's embeddings guide does: documents and query become embeddings, and a nearest neighbor search by distance in the embedding space picks the most relevant document.